**How to plan infrastructure and capacity for Claude Sonnet 5.6**

These steps are for teams that operate Messages API workloads and are preparing to switch models.

1. **Confirm support along the whole path.** Change the model ID to `claude-sonnet-5-6`, then verify that your platform, deployment, region, SDK, and any gateway support it. This comes first for every starting model.

2. **Check Google Cloud endpoints.** If you reach the model through Claude Models on Google Cloud (Google managed) and are leaving Claude Sonnet 4.6, Sonnet 4.5, Sonnet 4, or Haiku 4.5, replace regional endpoints.

3. **Revisit commitments.** From those same four models, a team that holds a Priority Tier commitment plans its Claude Sonnet 5.6 capacity without Priority Tier.

4. **Cap batch output.** Keep each batch request to 128,000 output tokens. This step is for code leaving Sonnet 5.5, Sonnet 5, Sonnet 4.6, or Haiku 5.5.

5. **Measure tokens.** Take a few whole requests and compare token usage on the old and new models, whichever model you start from. Coming from Sonnet 4.6, Sonnet 4.5, Sonnet 4, or Haiku 4.5, budget for more tokens for both text and images, and update code that rescales image coordinates. Against Sonnet 4.6, Sonnet 4.5, and Sonnet 4, the price per token is lower, but identical text yields about 30 percent more tokens.

6. **Test, then switch.** Run everything in a development environment before production traffic moves. If your current model is Sonnet 5.5 and your volume on the Claude API is heavy, shift that traffic gradually.